Under CCPA / CPRA (California Consumer Privacy Act / California Privacy Rights Act), according to the `compliance-check` skill in Anthropic's Legal Productivity Plugin, a business must provide a privacy notice at or before collection. That notice describes the categories of personal information collected and the purposes. The skill adds an obligation on service provider agreements: such contracts must restrict use of personal information to the specified business purpose.